User details in a retrieved spend limit increase request appear, in the Claude API's example response, as objects typed `"user_actor"`. Each one carries a `user_id` such as `"user_01WxYzAbCdEfGhJkMnPqRsTu"`, an `email_address`, a `name` and a boolean `deleted` flag. At the top level of the example from the beta Get Spend Limit Increase Request endpoint, the fields holding these objects are `actor` and `resolved_by`.